Producing no practice question is better than producing one that confidently teaches a wrong legal rule. The comparison matters because a bar practice question always states a rule, so an error in that rule is built into the question. This principle is the basis of the confidence discipline in bar-prep-questions, the skill for multiple-choice and essay bar practice in the law-student plugin of Anthropic's claude-for-legal GitHub repository.